A developer at a logistics company runs a nightly job that copies Compliance API records into a data warehouse. When a call fails, the job logs only "request failed", so there is nothing useful to send to support.

The Compliance API on Claude Platform already supplies the missing detail, because it reports failures in the standard Claude API error format. A failed call has three parts: a status code outside the 2xx range, a `request-id` header on the response, and a JSON body. The body holds an `error` object with two fields, `type` and `message`.

The job should write the status, `error.type`, `error.message` and the `request-id` value to its log for each failure. Of these, the `request-id` value is the one to include when the developer escalates the problem to support.